`ProcessError` in the Python Agent SDK (`claude-agent-sdk`) signals that the Claude Code process failed. It is a subclass of `ClaudeSDKError`, the SDK's base exception. Each instance exposes two attributes: `exit_code`, typed `int | None`, and `stderr`, typed `str | None`. Both default to `None`, so code that reads them should allow for a missing value.

```python
class ProcessError(ClaudeSDKError):
    def __init__(
        self, message: str, exit_code: int | None = None, stderr: str | None = None
    ):
        self.exit_code = exit_code
        self.stderr = stderr
```